Anjali, a travel-agency developer, sends one request per customer question. A trip that needs a flight lookup followed by a hotel lookup never gets finished, because her code stops after the first reply.

She needs a bounded loop, like `processQuery` in the Model Context Protocol (MCP) client tutorial for TypeScript (TypeScript MCP SDK 2.0.0 or higher, with `@anthropic-ai/sdk`). It adds the question to the stored conversation, calls the Messages API on each turn, and gathers the reply's text blocks.

```typescript
const ANTHROPIC_MODEL = "claude-haiku-5-5";
const MAX_TOKENS = 10000;
const MAX_TOOL_TURNS = 10;

async processQuery(query: string) {
  this.messages.push({ role: "user", content: query });
  const finalText: string[] = [];

  for (let turn = 0; turn <= MAX_TOOL_TURNS; turn++) {
    const response = await this.anthropic.messages.create({
      model: ANTHROPIC_MODEL,
      max_tokens: MAX_TOKENS,
      system: SYSTEM_PROMPT,
      messages: this.messages,
      tools: this.tools,
    });
    for (const block of response.content) {
      if (block.type === "text") finalText.push(block.text);
    }
    // stop_reason checks and tool calls follow
  }
}
```

The constants sit outside the `MCPClient` class. `SYSTEM_PROMPT` holds the assistant's instructions, and `this.tools` holds the MCP server's tools.